**Worked Example: Two Ways to Start a Due Diligence Checklist**

An associate at a private equity firm has the private-equity vertical plugin from anthropics/financial-services, the Anthropic repository titled Claude for Financial Services. A vertical plugin there is a bundle of skills, slash commands and data connectors for one area of financial services. The associate needs a due diligence checklist, and producing one is the stated purpose of the plugin's `dd-checklist` slash command, defined in `plugins/vertical-plugins/private-equity/commands/dd-checklist.md`.

*Case 1: the target is named.* The command's argument hint is `[company name]`, so the associate types the name of the target, here a made-up company, after the command:

```
/dd-checklist Acme Logistics
```

The command instructs Claude to use a company name when it gets one, so Acme Logistics becomes the subject of the checklist.

*Case 2: no target is named.* The associate runs the command alone:

```
/dd-checklist
```

Here the command's fallback applies: "Otherwise ask the user for the target company and deal details." Claude is directed to request two things from the associate, the company under review and information about the deal.

*What both cases share.* The task is the same either way. Claude is told to load the `dd-checklist` skill and build a due diligence checklist that is comprehensive and sector-tailored, with status tracking included.

*After the checklist is drafted.* According to the repository's README, users are responsible for verifying outputs and for compliance with the laws and regulations that apply to their firm. The README also states that nothing in the repository is investment, legal, tax or accounting advice.